Asynchronous validation is how Claude's Message Batches API checks the `params` object, meaning the Messages API parameters attached to each request in a batch. The check runs in the background, and any validation errors it finds are returned once processing of the entire batch has ended. A developer therefore learns late about a badly shaped request. Sending the same request shape to the Messages API first shows whether the input is built correctly before the batch is submitted.